`ant beta:worker run --workdir <dir>` is the entrypoint for a container launched by an `--on-work` script in a self-hosted Claude Managed Agents setup. On the host, `ant beta:worker poll --on-work <script>` invokes your script once per work item, and a typical script starts a fresh container for each session. If the session needs memory stores, make the SDK worker the container's entrypoint instead.

```sh
# on the host
ant beta:worker poll --environment-id env_... --on-work <script>

# container entrypoint
ant beta:worker run --workdir <dir>
```